**My MCP sign-in error in Claude Code just says `from the MCP SDK for` and a blanked-out URL. Where did the details go, and could this be the HTTPS problem?**

Claude Code redacted them. It considers an MCP server URL possibly secret when it has a query string or a long random-looking path segment, and for such a server it redacts sign-in errors raised by the MCP SDK before displaying or logging them.

Other SDK errors take that same shape, so the wording alone doesn't identify the cause. It can be the "Refusing to send credentials to non-https token endpoint" error only if the server's token endpoint uses `http://` at an address other than `localhost`, `*.localhost`, `127.0.0.1`, or `::1`.